**Q: What's `capability_rejected: prompt_too_long`? Seeing it with Claude Code behind a Claude apps gateway.**

That token is how a Claude apps gateway reports an oversized prompt, meaning the conversation plus attached files exceeds the model's context window. The gateway uses it when a cloud upstream rejects the request in the provider's own error shape. Claude Code treats `capability_rejected: prompt_too_long` the same as its `Prompt is too long` error, so you recover the same way: `/compact` summarizes earlier turns, and `/clear` starts fresh.

Your version matters. Before v2.1.228, Claude Code didn't recognize the token, so auto-compact, its automatic summarizing of the conversation, didn't trigger on it.